Priya is drafting a spec for a volunteer-scheduling app that an autonomous agent will build, and she worries that nothing in it says when the work counts as finished. She is adapting `prompts/BUILD_PLAN_TEMPLATE.md` from anthropics/riv2025-long-horizon-coding-agent-demo, a GitHub repository built for the AWS re:Invent 2025 demo, now archived and no longer maintained.

The template's `<success_criteria>` section is where she defines what "done" looks like, across five dimensions:

- Functionality: which features must work.
- User experience: responsiveness, transitions, feedback.
- Technical quality: TypeScript strict mode, no console errors, tests pass.
- Visual design: adherence to the aesthetic guidelines, the design system defined earlier in the plan.
- Build: a clean build with no warnings.

Under functionality, Priya might write that shift sign-up and cancellation must work, then fill in the other four the same way.